A platform engineer at a game studio has finished building a service that checks signed tokens and forwards requests to the studio's build systems. He wants Claude in Slack to start calling it, but he holds no admin role in the studio's Claude organization and wonders whether he can finish the job alone.

He can't make the console connection himself. In Claude Tag, federated agent access lets Claude prove its identity to a company's systems with a short-lived signed token, and the connection is made in the console by an organization Owner, or by an admin with full Claude Tag management permission. This applies to connecting a gateway like his, a cloud role or an authorization server.

His next step is to ask an Owner or such an admin to open **Federated agent access** under **Claude Tag** and connect the gateway there.